**Glossary: terms you meet when working with Claude's thinking**

**Thinking.** The reasoning that Claude does before it answers, kept apart from the answer. All of it is billed as output tokens, whether or not the developer sees it.

**Thinking block and redacted thinking block.** The two kinds of block that thinking can add to a Claude response. They come with summaries and signatures, they can stream, and an application can return them to Claude in a later request. Blocks go back unchanged, including the empty ones.

**Summary.** A readable account of the reasoning that fills each thinking block when a Messages API request sets `display` to `"summarized"`, as in `thinking={"type": "adaptive", "display": "summarized"}` in the Python SDK. Asking for it leaves the cost unchanged.

**Preserved thinking.** The set of checks that decides whether Claude can use thinking blocks returned from earlier turns. Changing the system prompt, the tools or earlier messages can make later thinking blocks invalid.

**Effort.** The control over how many tokens Claude spends on a response. With a single model, a developer can give up depth to gain speed and lower cost, or go the other way. Higher effort suits shallow answers, and lower effort suits routine requests that cost too much or take too long.

**Context window use.** Thinking takes up room in the context window. Earlier thinking blocks stay in the conversation and count as input, and which of them are kept varies with the Claude model.

**Thinking block clearing.** The feature that frees the context space held by earlier thinking blocks.